A developer-tools team runs a nightly dependency-upgrade bot from cron jobs and hand-built containers. They want a hosted agent product instead, still reached through their Google Cloud project.

Claude Managed Agents, which covers agents, sessions, sandboxes and scheduled deployments, is available through Claude Models on Google Cloud (Anthropic managed). Sessions are included. Scheduled deployments, cloud sandboxes and GitHub access match this bot's needs, and all three are beta.

The other beta features offered are agent configurations, async tools, self-hosted sandboxes, event deltas, memory stores, outcomes, permission policies, session budgets, vaults and multiagent orchestration, which includes dynamic workflows and session threads. Certain Messages API features, the Files API and the MCP connector among them, work with Claude Managed Agents too. If the team chooses self-hosted sandboxes, it should first read the unsupported-feature entries on memory stores and workers.